Before spending an afternoon creating a chat bot and copying tokens, a platform engineer named Oluwaseun wants to see what sending a message into a live Claude Code session actually looks like.

Fakechat was made for this. It is an officially supported demo channel, a channel being an MCP server that pushes events into a running Claude Code session. Fakechat runs a chat UI on localhost, with nothing to authenticate and no external service to configure. After he installs and enables it, text that he types in the browser arrives in his session, Claude replies, and the reply shows up back in the browser. He can try Telegram, Discord, or iMessage afterward.

Channels are in research preview, and the plugin requires Bun. Claude Code itself must be authenticated with a claude.ai account or a Claude Console API key. Installation starts at the Claude Code prompt:

```text
/plugin install fakechat@claude-plugins-official
```